**Surely a user's recurring Claude runs time out after a day once they're off the allowed network, the way in-progress chat tasks do?**

They don't. The limit of up to 24 hours applies to a task already underway in a chat. When the Claude Enterprise IP allowlist (beta) blocks a user, that user's cloud scheduled tasks keep starting new runs, on schedule or on GitHub events, with no time limit.

This holds for scheduled tasks in Cowork, scheduled tasks in the unified Claude experience, and Claude Code cloud scheduled tasks. While the runs continue, the blocked user can't open or change those tasks in the Claude apps from outside the list.